**Code review: custom credentials for `AnthropicBedrock` in an edge function**

This JavaScript change uses the Anthropic SDK for AWS Bedrock (`@anthropic-ai/bedrock-sdk`) on Vercel Edge Runtime, with temporary AWS credentials. Its Jest 29 tests run in the `"jsdom"` environment.

```js
const client = new AnthropicBedrock({
  awsRegion: 'us-east-1',
  providerChainResolver: async () => {
    return {
      accessKeyId: 'your-aws-access-key-id',
      secretAccessKey: 'your-aws-secret-access-key',
    };
  },
});
```

**Comment 1: the approach is right.** Vercel Edge Runtime isn't Node, and the default AWS credential provider chain is unavailable there, which is the situation `providerChainResolver` addresses. Setting the AWS region with `awsRegion` is also fine.

**Comment 2: one function layer is missing.** The resolver returns the credentials object directly. It should return a credential provider, an async function matching the `AwsCredentialIdentityProvider` interface, and the provider returns the credentials.

**Comment 3: add the session token.** Alongside `accessKeyId` and `secretAccessKey`, the object may carry `sessionToken`. That field is optional and is meant for temporary credentials, which this service uses.

```js
const customCredentialProvider = async () => {
  return {
    accessKeyId: 'your-aws-access-key-id',
    secretAccessKey: 'your-aws-secret-access-key',
    sessionToken: 'your-aws-session-token',
  };
};

const client = new AnthropicBedrock({
  awsRegion: 'us-east-1',
  providerChainResolver: async () => {
    return customCredentialProvider;
  },
});
```

**Comment 4: change the test environment.** The library supports Jest 28 or greater with the `"node"` environment, and `"jsdom"` is not supported at this time. Please move these tests to `"node"`. The plan to share this module with the React Native app also needs rethinking, since React Native is currently unsupported. Interest in other runtimes can be registered by opening or upvoting a GitHub issue.